# Reference server and production server compared

The merchant-mcp-server in anthropics/commerce-agents is a reference implementation of the MCP server that a merchant agent hosted on Managed Agents calls. Its README describes how a production server should differ, chiefly in how it knows who is calling.

| Question | Reference server | Production server |
|---|---|---|
| Whom does it act for? | One store and one operator | The merchant and operator of each authenticated request |
| Where does identity come from? | `MERCHANT_MCP_MERCHANT_ID` and `MERCHANT_MCP_OPERATOR` | The request, turned into a `MerchantSessionContext` per connection |
| How is it reached? | At 127.0.0.1:8201/mcp by default | Behind HTTPS, with a credential registered in a Managed Agents vault |

The operator matters because the change ledger stamps that name on every change. A production server keys the executor, the ledger and memory by the merchant and operator it derived. Neither value is ever a tool argument.

The reference server starts with this command:

```bash
python merchant-agent/managed-agents/merchant-mcp-server/merchant_mcp_server.py
```

Besides the two identity variables, it reads `MERCHANT_MCP_HOST`, `MERCHANT_MCP_PORT`, `MERCHANT_MCP_SESSION_ID` and `MERCHANT_MCP_MEMORY_FILE` from the environment. Pointing it at any host other than loopback is refused, through code in `commerce_common.mcp_server`, unless `MERCHANT_MCP_UNSAFE_ALLOW_NO_AUTH=1` is present. That variable declares that an authenticating gateway of your own sits in front of the server.